Step 4 of the `research-start` skill, in the legal-clinic plugin of Anthropic's claude-for-legal repository, covers the case where a student uploads research already done. Claude is told to read it, summarize what it covers, and identify what the research roadmap suggests that the student has not yet found. It also adds a flag on a cited case, sending the student to a citator, which verifies that a case is good law:

```
[VERIFY: the case you cited — [name] — run through a citator (verify it is good law) it, it may have been distinguished or limited]
```